**Q: Each of my open workbooks has its own Claude for M365 pane, so they're independent. I can run jobs in all of them at once without them interfering, correct?**

The panes are separate, but the process behind them is shared. Workbooks opened in the same instance of Excel share one Excel process, and every Claude for M365 pane sends its commands to that process. Office queues the command batches it receives, up to 50 at a time, and more batches cause errors. When the computer is short of CPU or memory, the wait grows, and Excel can stall or crash. Close the files you are not working in, and handle large files one at a time.